**Q: Our dependency inventory lists the Anthropic SDK for Java as MIT-licensed. Is that still right?**

That entry is out of date for current versions. The Anthropic SDK for Java is licensed under the Apache License, Version 2.0. The project changed from the MIT License, and two things remain under MIT: versions of the SDK that were released before the change, and third-party contributions that were merged before it.

The accurate entry therefore depends on the version of `com.anthropic:anthropic-java` that you use. A version released before the change is still MIT-licensed. For one released after it, Apache 2.0 is the project's license, while third-party contributions merged before the change keep the MIT License.